A revenue operations analyst is asked whether the company's AI workflows can look across all of its customers, or only at whichever account someone happens to paste in. Her leadership wants workflows that spot what needs doing and then do it. The company keeps its customer data in Gainsight CS, so she reads the Gainsight (CS) listing in the Claude marketplace. Its claim is that "with unified, real-time context from Gainsight CS," a user's AI workflows can identify and execute actions across that user's entire customer book of business, meaning the full set of accounts. The claim has two halves, finding actions and carrying them out, and the listing ties both to that unified, real-time context. She reports it as the listing's own description.